**What exactly do I run to check an MCP tunnel release's signatures?**

For a Claude Enterprise MCP tunnel release, use cosign 3 or later. Run `cosign verify` for the signature and `cosign verify-attestation --type slsaprovenance1` for the provenance on the Helm chart and both images. Replace the placeholders with digests from the MCP tunnel releases page.

```bash
(
  set -- \
    --certificate-identity-regexp '^https://github\.com/anthropics/(mcp-gateway|tunnel)/\.github/workflows/publish\.yml@refs/heads/main$' \
    --certificate-oidc-issuer https://token.actions.githubusercontent.com
  for REF in \
    us-docker.pkg.dev/anthropic-public-registry/charts/tunnel@<chart-digest> \
    us-docker.pkg.dev/anthropic-public-registry/images/tunnel-gateway@<gateway-digest> \
    us-docker.pkg.dev/anthropic-public-registry/images/tunnel-client@<client-digest>
  do
    cosign verify "$@" "$REF" > /dev/null &&
      cosign verify-attestation --type slsaprovenance1 "$@" "$REF" > /dev/null &&
      echo "Verified $REF" || exit 1
  done
)
```

The loop prints a `Verified` line for each artifact that passes both checks and stops at the first failure. Expect three lines.